SEP-2567 (created 2026-03-11) points out that Model Context Protocol (MCP) session IDs were already capability-bearing in practice. Its example is the MCP Python SDK: the stateful session manager routed by `Mcp-Session-Id` alone and did not verify that the request's authenticated identity matched the one that created the session. A leaked session ID therefore allowed hijack by any other authenticated principal. The advice to validate `(id, auth_context)` on every call applies equally to session IDs and to the explicit state handles that replace them.